**With `CLAUDE_CODE_DISABLE_NONESSENTIAL_TRAFFIC` set, can I still use Remote Control and message my other Claude Code sessions?**

Remote Control is out. It can't be used when either `CLAUDE_CODE_DISABLE_NONESSENTIAL_TRAFFIC` or `CLAUDE_CODE_DISABLE_FEATURE_FLAGS` is set; both variables can stop Claude Code from fetching the feature flags that Anthropic uses to turn some features on. `DISABLE_TELEMETRY` and `DO_NOT_TRACK` can also stop the fetch, but for those two, check the Remote Control requirements.

Messaging depends on where the other session lives. Sessions on the same machine can still message each other with fetching off. Reaching a session beyond this machine fails when fetching is off and Remote Control is unavailable, which is your situation.